**Conditioned versus unconditioned `AssumeConsole` statements on Claude Platform on AWS**

`aws-external-anthropic:AssumeConsole` lets an IAM principal sign in to the Claude Console, and the way it is granted determines which Console roles are selectable. The principal is confined to one role only when the permission is allowed solely in a statement with a condition on `aws-external-anthropic:Capability`, set to `admin` or `developer`. If some other statement also allows it, for instance through `aws-external-anthropic:*`, both Admin and Developer become available on Claude Platform on AWS.